The guard rails in the Claude Gateway Terraform (Cloud Run) example of anthropics/claude-code are "tuned so accidental deletion is hard but greenfield teardown stays easy". Two of them concern APIs and IAM. With `disable_on_destroy = false` on the APIs, tearing down the config never disables those APIs. For IAM, the example uses non-authoritative `_member` resources, so other bindings on the project or on secrets are never clobbered.